**Q: While customer-inquiry-intake is already reading the drawing, could it give me rough machine hours too? It would save a step.**

It won't. The customer-inquiry-intake skill in Anthropic's Claude for Manufacturing plugin stops at the registers of missing and ambiguous requirements, the questions for the customer, and the bid/no-bid recommendation. It cites only the actual-cost evidence behind its score: work order, date and outcome. It produces no machine hours, setup or cycle times, per-operation work content, comparables analysis or costing. Those belong to the `quote-build` skill, after the later checkpoint called Gate 3. An hours figure written at intake would be a second, unlabelled estimate of the same job, and the quote would have to pick between the two.